**Is the workspace unchanged after the error?**

Read the error's `message` to find out. If it lists saved changes, those changes went through, and otherwise the failed Admin API request to attach your Enterprise Frontier Safeguards (EFS, in beta) Google Cloud Storage bucket altered nothing. This holds for `storage_not_attachable`, `storage_profile_mismatch`, `storage_verification_failed`, `approval_required`, `human_review_on_with_external_storage`, `workspace_policy_violation` and `baa_confirmation_required`. The code itself is returned in `error.details.error_code`.